**Decision guide: does a request call for `1password-environments`?**

`1password-environments` is one of the two components of 1Password Developer Tools, a plugin for Claude. It manages secrets in 1Password Developer Environments, called Environments for short. The questions below match a user's request against the uses that the component's description names.

*Is the request about a .env file?* A .env file holds a project's environment variables. When the user asks to import such a file or to mount it, `1password-environments` is described as the component to use.

*Does it concern the Environments themselves?* Listing Environments and creating an Environment are both named uses.

*Is the user asking about what an Environment holds?* The description covers viewing Environment secrets and adding them.

*Has the user a credential to put away?* Storing an API key or a token is also among the stated uses of `1password-environments`.

A yes to any of these questions means that the request fits the component's described purpose.

*What else comes with the plugin?* The other component of 1Password Developer Tools is named `1password`, and it runs on the user's own computer.

*What is the plugin for overall?* According to its listing in the Claude marketplace, at claude.com/marketplace/plugins/1password, 1Password Developer Tools keeps secrets, API keys and tokens out of committed .env files, meaning .env files saved into version control. The listing says it does this by importing and mounting those values as 1Password Developer Environments.